Tomás is reviewing a pull request to the Anthropic TypeScript SDK in which three separate checks on an option all fail with the same short message. A user who hit it would not know which check failed or what to change.

CLAUDE.md, the contributor guide in the anthropic-sdk-typescript repository, gives him grounds to ask for a rewrite. It requires error text to be actionable, and it spells out what that means: the message names the option, says where its value came from, and states the fix. Each failed check has its own message, so the three checks need three messages. The message also includes the actual value that failed. There is one exception to that last part: when the value is a secret, it stays out of the message.